**Blocking an MCP tool call by the value of one argument**

Sometimes an MCP tool should stay usable in Claude Code, yet certain calls to it should be refused because of what Claude passes in one parameter. A settings file can express that with a deny rule naming the server, the tool, the parameter and the value, written as `mcp__<server>__<tool>(param:value)`. Check the installed version first: support for these parameter rules on MCP tools in settings files starts at Claude Code v2.1.352.

```json
{
  "permissions": {
    "deny": ["mcp__github__create_pull_request(repo:acme-private*)"]
  }
}
```